**`PreSkillShellCommand` hook in Claude Code**

A `PreSkillShellCommand` hook logs or blocks the injected commands of a Claude Code skill. Injected commands are shell commands written as `` !`<command>` `` in `SKILL.md`, which run as the skill loads so that their output replaces the placeholder. The hook covers the ones that pass Claude Code's permission check. It is needed because `PreToolUse` hooks don't fire for injected commands that run while the skill is loading.